**Decision guide: does a task match GetSearchablePDF?**

Superdocs makes a plugin called GetSearchablePDF, which appears among the plugins in the Claude marketplace. Three questions show whether a given task matches the job that its listing describes.

1. **Is the starting file a scan or an image?** The listing names scanned PDFs and images as the material that GetSearchablePDF converts. A printed report that was run through a scanner and saved as a PDF belongs to the first group. A picture file that shows a page of text belongs to the second.

2. **Is a searchable PDF the wanted result?** A searchable PDF is one in which words can be found with a search. This is the output that the listing describes, whether the task begins with a scanned PDF or with an image.

3. **Does someone need to lift text out of the document?** The listing says that the text of the resulting PDF is "selectable, copyable". Someone who wants to quote a paragraph from a scanned report would need both properties: selecting the passage, then copying it elsewhere.

When the answers are yes, the task fits the stated purpose of GetSearchablePDF. A reader who also wants to know where the plugin comes from will find two details on its marketplace page: the credit to Superdocs as maker, and the mark "Anthropic verified".